Quality in a daily plant report can mean first-pass yield or "good ÷ (good + scrap)", and a site-level OEE (overall equipment effectiveness) figure depends on its roll-up method and on any assets left out. The claude-for-manufacturing pulse day record requires both to be written down. The quality definition, as the report stated it, goes in `quality_convention`. The roll-up method, the excluded assets and the reasons for excluding them go in `oee_basis`.